**Q: I work in university fundraising, and a colleague mentioned that Syracuse got its donor lookups down from a couple of weeks to almost nothing using Claude. Is that accurate?**

Yes, that matches what Anthropic reported. Its Claude Enterprise case study on Syracuse University says that donor query turnaround used to take two weeks and was reduced to minutes, a result it also describes as instant. The change came from Claude-powered search across the university's institutional data.

The people who benefit are Syracuse's advancement staff, who gained immediate access to filtered, personalized reports. Fundraising was one of three areas, along with advising and operations, that Syracuse's data and AI team set out to support when it connected Claude's models to university data.